# Decision guide: `cwd` or `repo` in a Claude Code deep link

A Claude Code deep link is a `claude-cli://open` URL that starts Claude Code in a new terminal window. Two query parameters can set the directory where the session begins. Pick between them by asking whether everyone who clicks keeps the project in the same place.

**Choose `cwd` when the path is identical for everyone.** A standardized devcontainer or a VM image is the typical case. The value is an absolute path. Claude Code rejects network paths and UNC paths, paths with `..` segments, and paths that include invisible or bidirectional control characters.

```text
claude-cli://open?cwd=/workspace/payments
```

**Choose `repo` when the link is shared and people clone to different locations.** The value is a GitHub slug in `owner/name` form, and Claude Code maps it to a local clone that it has seen before.

```text
claude-cli://open?repo=acme/payments
```

The mapping comes from past use. Whenever someone runs `claude` inside a Git repository, Claude Code records that directory's path against the repository's slug, with clones and worktrees tracked as separate entries. The link opens whichever of them hosted the most recent `claude` run, and the welcome header displays the chosen path for confirmation. A person with no matching clone lands in their home directory instead.

**Do not combine them in the hope of a fallback.** When a link includes both parameters, `cwd` wins and `repo` is ignored. This holds even when the `cwd` path does not exist on the machine.

| Situation | Parameter |
| - | - |
| Same absolute path on every machine | `cwd` |
| Each person clones somewhere different | `repo` |